For Director-level finance analysis on live NetSuite data, the Claude plugin marketplace on claude.com lists a plug-in called NetSuite Finance Analyst. Its tagline reads, "Deliver Director-level finance analysis on live NetSuite data." A team that wants this kind of analysis also needs the NetSuite AI Connector Service, which the marketplace listing names as a requirement of the plug-in.